Claude Code sits at the center of every internal agent at etoro, according to Anthropic's case study. etoro's first fleet of agents had run on an open-source framework, and the team said that experience taught it that "the demo is easy, the loop is everything." Rather than maintain that loop itself, etoro adopted Claude Code. Its engineers were then left to build how agents route work, delegate to each other, judge their own output, and stay safe.